**Why does my truncated Claude response end with a `thinking` block?**

*It hit `max_tokens` right after a tool call. I thought progress notes only ever came before a tool call, so a trailing one looks broken.*

This is a known case. On Claude API models that support progress updates (beta), such as Claude Sonnet 5.6, an update is usually a `thinking` block introducing a tool call. A response can also stop shortly after a tool call or result, on `max_tokens`, `model_context_window_exceeded` or `stop_sequence`. Its final block can then be an update that stands in for the work left unfinished.

It can appear but isn't guaranteed to, and with Resumable Messages turned on the response has no such block.